**A parsed-type cache for Java client performance**

Caching the parsed type was the performance change made to Anthropic's Java client on April 3, 2025. The place where that cache was added is `HttpResponseFor`. It shipped in version 1.1.0 of the Anthropic Java SDK (anthropic-sdk-java), which also exposed a request body setter and getter and extracted ContentBlockDelta events into their own schemas.